**Q: I keep seeing "Claude Cowork" mentioned. Isn't it just chat under another name?**

No. Claude Cowork brings Claude's agentic capabilities, meaning its ability to carry out work over many steps, to Claude.ai and the Claude Desktop app. It is built for multi-step knowledge work beyond coding. Where a prompt-by-prompt exchange has Claude respond to each message in sequence, Cowork lets Claude take on a complex, multi-step task and execute it on your behalf. You delegate the job and come back to a polished deliverable, such as a formatted document, a set of organized files, or synthesized research.